# Five mistaken beliefs about the SDK browser toolset

Each belief below concerns the beta browser toolset in Anthropic's Python and TypeScript SDKs, where a driver subclasses `BetaAbstractBrowserToolset20260801` and the tool runner drives the agentic loop.

**"A driver must implement every browser action."** Override only the members your browser supports. The rest are declared to the API as disabled, unless an `execute` override alters that. A call from Claude to a missing member yields an SDK error, and the run proceeds.

**"Calls begin as soon as Claude writes them."** By default they wait until the response is complete. Early start is opt-in: give the runner `stream=True` and `run_tools_eagerly=True`, or `stream: true` and `runToolsEagerly: true` in TypeScript. Streaming also means each loop pass delivers a stream where a message used to be.

**"Early start makes calls parallel or skips checks."** It moves only the starting moment. The URL policy, file policy and `confirm` callback still come before each call, although `confirm` may now fire mid-stream. A toolset executes one call at a time in Claude's written order, and a failure still stops its later calls in that turn.

**"Breaking out of the loop cancels an eager call."** Nothing recalls a call that has started. When the loop ends early or the response is cut off, for instance at `max_tokens`, the browser or computer action takes effect and its result is never read by Claude.

**"The runner absorbs every error."** `ToolsetUsageError` goes straight to the caller of the tool runner or of `tool_result` (`toolResult`). The SDK raises it on configuration errors, misuse during a call, calls made after `close`, and any exception out of `_browser_state` (`browserState`), even a `ToolError`.